**Q: With Claude's advisor strategy, the smarter model runs the task and hands the small jobs down to cheaper models, right?**

It works in the other direction. In the advisor strategy on the Claude Platform, the faster, affordable model is the one that makes the call, and it calls a more intelligent model. The more intelligent model's job is to evaluate plans or work, and the purpose is to improve performance. Anthropic's description reads: "Faster, affordable models call more intelligent models to evaluate plans or work to improve performance." Anthropic's Claude Platform page labels the advisor strategy as a beta feature.